Aiko's platform group has dozens of small shell files that their Claude Code plugin runs on events. Some scan for problems, some lint code and some notify colleagues, and different specialists look after each kind. New hires cannot tell which file belongs to whom.

Purpose-based hook organization addresses this. A hook is something Claude Code calls when a matching event occurs. In this pattern there is still one `hooks.json`, while the scripts under `hooks/scripts/` are grouped by functional purpose. The plugin-structure skill of the plugin-dev plugin (anthropics/claude-plugins-official) recommends it for many hook scripts, clear functional boundaries and team specialization, which describes Aiko's group.

```
hooks/
├── hooks.json
└── scripts/
    ├── security/
    │   └── check-credentials.sh
    ├── quality/
    │   └── lint-code.sh
    └── workflow/
        └── notify-team.sh
```